Handling Black Friday and holiday peaks without hiring temporary staff is one benefit Anthropic claims for virtual assistants in retail. Others are fewer routine calls, instant answers available 24/7, and representatives freed for complex, high-value interactions. Confidence in the approach rests on its limits: transactions, inventory and pricing systems stay untouched while informational queries are answered, and customers opt in without losing existing channels. Anthropic's Enterprise AI Transformation Guide for Retail makes these points about its AI-powered customer service and support pilot.